**Circling diseased leaves on greenhouse photos**

Yusuf's greenhouse dashboard sends 3840x2160 px crop photos to Claude Opus 5.6 (`claude-opus-5-6`) and draws a rectangle wherever it reports blight. The rectangles sit above and to the left of the real spots.

Claude Opus 5.6 returns absolute pixel coordinates for points and bounding boxes, and they refer to the image it processes after resizing. This model is on the high-resolution tier, which downsizes a 3840x2160 px image to 2576x1449 px, so the numbers describe the smaller picture.

Yusuf can pre-resize each photo to fit the model's limits, or rescale the returned coordinates to his original. Marking the `image` block with `"oversized_image": "error"` makes the API reject an oversized photo with an error instead of resizing it, which is important in coordinate workflows like this one. The coordinates remain approximate, so he verifies them before relying on them.